An AI handling home care calls "has to meet people where they are emotionally, not just process a transaction." The reasoning behind that requirement is that caregivers who call out of a shift are often stressed, embarrassed, or in a real emergency, and that clients' relatives are scared. The statement comes from Victor Hunt, CEO of Zingage, quoted in Anthropic's case study on the Claude-powered home care agent platform.